**Cancelling a Zoom token from the app side**

An app that wants to end a Zoom token deliberately sends the access token in a form-encoded field named `token`, authenticating with its client ID and secret as base64-encoded Basic credentials. Afterwards, the example in the partner-built Zoom plugin's token-lifecycle guide (anthropics/knowledge-work-plugins) clears the user's saved tokens from the database with `await deleteUserTokens(userId);`. The request is a POST to Zoom's revoke endpoint, `https://zoom.us/oauth/revoke`.

```
POST https://zoom.us/oauth/revoke
Authorization: Basic base64(CLIENT_ID:CLIENT_SECRET)
Content-Type: application/x-www-form-urlencoded

token=<access_token>
```